After an analysis is finished, presentation work remains, and Anthropic prepared repeatable workflows for it. An investment banking deck can be checked for number consistency, data-narrative alignment, and language polish. A deck that already exists can be refreshed with new information or more data, and a competitive landscape deck can be built with market positioning and peer deep-dives. These workflows make up the starter skills that Anthropic preloaded in Claude for PowerPoint.